# Troubleshooting: remote sessions and the Compliance API's messages endpoint

The Compliance API lists remote sessions (Cowork sessions in Anthropic-managed cloud environments) at `GET /v1/compliance/apps/sessions/remote` and serves their transcripts from a separate messages endpoint. The symptoms below come up when a client uses both.

**A session appears in the list, but the messages endpoint returns 404.**
Check the session's `status`. If it is `pending`, the 404 is expected. `pending` is a brief transient state that resolves before any transcript content exists. The list endpoint includes such sessions, while the messages endpoint answers 404 for them.

**A session that used to be listed is gone.**
One cause is deletion. Deleted sessions are not returned by the list endpoint or by the messages endpoint, so switching endpoints will not bring one back.

**The client fails on a `status` value it does not know.**
The known lifecycle states are `active`, `paused`, `archived` and `failed`, which the owning product surface exposes, plus `pending`. Any other value should be handled as an unknown state rather than raised as an error.

**`started_by_user.email_address` is null for every session whose transcript is fetched.**
The `started_by_user` object names the person who initiated an agent-owned session. The messages endpoint does not resolve email addresses, so that field is always null in its responses. Take the address from the list endpoint, which returns it for users who are still members of an organization the API key may read.